The skill-creator skill in Anthropic's financial-services repository lays out a six-step process for building a skill, a package of instructions and resources that extends Claude:

1. Understand the skill with concrete examples.
2. Plan reusable skill contents (scripts, references, assets).
3. Initialize the skill by running `init_skill.py`.
4. Edit the skill by implementing resources and writing SKILL.md.
5. Package the skill by running `package_skill.py`.
6. Iterate based on real usage.

The steps are followed in order. One is skipped only if there is a clear reason why it is not applicable.